**Automatic skill discovery from a folder layout**

For Claude to discover and use a skill automatically when a plugin is installed, the skill's SKILL.md file, which holds its custom instructions, goes in a skill folder inside a `skills/` directory at the plugin or project root. A path following Anthropic's example looks like this:

```
my-project/skills/my-skill/SKILL.md
```

Anthropic's guide "How to create Skills" gives this layout as the way to add a skill in Claude Code.